A small agency's account manager hits three snags in a week. A competitor search returns nothing, a colleague uses Claude only in the browser, and a client wants finished designs running as ads on Meta. The QuickDesign CLI skill, in the claude-plugins-community repository's `quickdesign` plugin, has a document in `references/` for each.

When `spy brands --search` on the Spy Brands competitor ad library returns 0 results, `spybrands-add-on-miss.md` says to confirm, resolve the brand's Facebook page, then run `spy add`. For claude.ai web users, `connecting-claude-ai-via-mcp.md` explains how to connect via MCP and what is available there versus CLI-only. For the client, `deploy-meta.md` covers the `meta` commands, which publish designs as PAUSED Meta ads and provide insights, report and radar analytics on the account's own Meta ad performance.